**Paddle MCP server: pricing and enterprise onboarding**

The Paddle MCP (Model Context Protocol) server gives a connected agent two capabilities that involve pricing, according to the Paddle listing on the Claude marketplace. First, the agent can build and evolve a pricing model, and this includes regional pricing and migrations. Second, it can onboard enterprise customers with custom pricing and manual invoicing. The server is remote and hosted.